**We submitted our Linked billing app and it's In review now. I thought the cap restrictions were only for the Testing status, but a test user still can't enter $200. Bug?**

That's expected. The restrictions cover three statuses: testing, in review, and not approved. In any of them, the approval page requires a spend cap (shown as a monthly spend limit) of $50 USD or less, and its amount field is prefilled with $50 USD. The **Continue without a limit** option isn't offered, and the cap can't be removed in the Claude Console afterward. The $50 USD ceiling also applies to the customer's Admin and Billing members. Linked billing is in beta under Claude Platform OAuth, and testing charges real money to each test user's organization.